The Pricing page of the Claude Platform documentation, at https://platform.claude.com/docs/en/about-claude/pricing, holds the full price list for Claude models. Batch discounts and prompt caching rates are part of that list. The caching rates are worth looking up per model, since a cache read is priced differently depending on which model serves it. On Claude Fable 5, for example, a cache read costs $1 per million tokens.